A developer's chat app connects to a tool server whose charting tool comes with its own interactive interface. He wants to show that interface, and so far he has hard-coded its address and opened a second connection to fetch it.

The Claude Agent SDK for TypeScript added two pieces for this in version 0.3.280. MCP Apps tools describe their interface with `ui` metadata that points to a `ui://` resource. Tool entries returned by `mcpServerStatus()` gained `_meta`, which carries that `ui` metadata so a host can find the resource. The new `readMcpResource()`, released as alpha, reads an MCP Apps `ui://` resource from an MCP server that Claude Code connected.

His app can look up the tool's `_meta`, then read the resource it names. Since version 0.3.301, `_meta.ui.visibility` is still reported when the rest of `_meta.ui` fails validation.